A setback need not count as failure if the project was conceived as a family of related projects. One core theme stays constant, while four paths branch from it: the original plan, a path if an assumption fails, a path if a technical barrier is encountered, and a path if the work is scooped. All are said to lead to impactful results, so adversity reveals which path the researcher is actually on. The Adversity Response Planning skill in Anthropic's Bio-Research plugin presents this idea as Phase 3, The Ensemble View.